# Worked Example: Rolling Out a Claude Tag Bundle and Changing One of Its Domains

Suppose an administrator manages a Claude Tag Bundle through Anthropic's beta Organization API. The Bundle holds a Bundle Domain, an entry that allows or blocks requests in the sessions that can use the Bundle. The administrator wants the Bundle usable across a Slack workspace that is already set up, and wants to switch that entry from allowing a host to blocking it.

The first call is Attach Bundle, aimed at the workspace:

```
POST /v1/organizations/claude_tag/bundles/{bundle_id}/targets
```

The endpoint would accept a single Slack channel too, but one workspace attachment makes the Bundle usable in the workspace and in every channel in it.

To see where the Bundle now applies, the administrator calls List Bundle Targets:

```
GET /v1/organizations/claude_tag/bundles/{bundle_id}/targets
```

Attached channels and workspaces come back newest first by `created_at`. Only those that the organization owns are included; an attachment to anything else has no Bundle Target, which is the record of an attachment, and so is absent.

Next comes Get Bundle Domain, which returns the one entry to be changed:

```
GET /v1/organizations/claude_tag/bundles/{bundle_id}/domains/{domain_id}
```

The change itself goes through Update Bundle Domain:

```
POST /v1/organizations/claude_tag/bundles/{bundle_id}/domains/{domain_id}
```

Ordinarily the administrator could send only the fields being changed, because an omitted field is unchanged, including inside `match`. This request alters `action`, however, so it must also carry `ports`, `methods`, and `path_patterns`. The Bundle Domain keeps its identifier through the update, and the same `GET` path reads it afterwards.